# Where work lives in the Claude Duet phone app

Claude Duet (research preview) is Anthropic's proactive agent, which you message the way you would message a trusted coworker. It can carry several jobs at once and keep working while you are away, so the phone app gives you a place to follow each stage of that work. Three tabs run along the bottom of the screen: Chat, Tasks, and Make. You can also add channels for separate topics.

**Chat** holds your main thread. The thread stays in one place, which lets Claude Duet pick up where you left off.

**Tasks** covers work in progress. It shows what Claude Duet is working on and highlights the tasks that need your input. Claude Duet can close a task itself when it can see that the task is over. If it closes one too soon, you can reopen it.

**Make** collects finished work. A research brief, a financial model, a slide deck, or a dashboard appears there once it is done.

**Channels** are separate spaces that you start for different topics. They share the same memory, so a channel divides up your conversations without dividing what Claude Duet remembers. Channels are optional, and you don't need any to get started. The time to add one is when a topic keeps coming up and you want it kept apart from the main thread. Some people keep one channel per client. Others keep one per area of the business, such as sales, staffing, and events.

A single job can touch all three tabs. You ask for a slide deck in Chat, look in Tasks to see whether the job is waiting on you, and find the completed deck in Make.